**`deleteSession()` and `SDKMirrorErrorMessage`**

`deleteSession()` was introduced in version 0.2.113 of the Claude Agent SDK for TypeScript. It removes a session either from disk or from a `SessionStore`, the type behind the alpha `sessionStore` option for mirroring transcripts to external storage. The same version extended the `SDKMessage` union with `SDKMirrorErrorMessage`, identified by `subtype: 'mirror_error'`, which the SDK emits when a `sessionStore.append()` batch fails.